**Briefing: Content Writer Skills - Automations.app and its planning skills**

Content Writer Skills - Automations.app is a plugin in the Claude marketplace on claude.com, where an "Add to Claude" link lets a user add it. Its listing describes a bundle of 16 practical content writing Agent Skills, each with its own name and its own writing or editing job.

**Range of work.** According to the listing, the 16 skills cover research briefs, article outlines, original blog drafts, tutorials, product and landing copy, case studies, evidence checks, substantive editing, SEO rewrites, repurposing, editorial calendars, accessibility, localization and content updates.

**Planning one piece.** The `content-brief-builder` skill takes a content request and turns it into a useful editorial brief, meaning a written plan for a piece of content. Six elements go into that brief:

- audience
- objective
- constraints
- source needs
- conversion intent
- measurable acceptance criteria

**Planning a schedule.** A second planning skill, `content-editorial-calendar`, produces an editorial calendar, which is a schedule of planned content. The listing says the calendar is meant to be useful and sustainable, and that it includes content roles, audience needs, dependencies, review owners and measurement checkpoints.

**What the two share.** Audience and measurement appear in both descriptions. The brief records the audience and sets acceptance criteria that can be measured, while the calendar accounts for audience needs and sets checkpoints for measurement. Review owners and dependencies are named only for the calendar, and source needs and conversion intent only for the brief.